**What happens to a background process in a Managed Agents sandbox?**

A dev server started in the background by a tool call has an uncertain life in a Claude Managed Agents cloud environment with async tools. An interrupt might not kill it, a few minutes without calls to the sandbox might, and its existence does not hold the session in `running`. Exported variables and the current directory are similarly unreliable: they may persist into the next call or another script, until a restart that can come at any moment. One command may also sit behind another, since all scripts on a thread use that thread's single `bash` shell.